Four named biases apply when an LLM judge, meaning a model used as the grader, scores a Claude Platform eval. Position bias is the influence of A/B order in a pairwise comparison. Verbosity bias is a preference for longer answers. Self-preference is a leaning toward outputs that resemble those of the judge's own model family. Label deference arises when the judge is told which response is the reference, the baseline or the human one. Guard against each of them.